**Decision guide: which details does a public body or university give for EFS?**

The application for Enterprise Frontier Safeguards (EFS), Anthropic's approval-only beta program, runs through the Verification Portal on Claude Platform, Claude Platform on AWS and Claude Models on Google Cloud (Anthropic managed). An ordinary company supplies its legal name and addresses, its registration country, number and date, its majority owner with any ownership record, and one or more public figures with a source (revenue, valuation, funding raised or employee count). The applicant also provides a government ID and selfie unless already verified in the portal. Public institutions and universities adjust that list.

**Are you a public body, such as a government agency?** Add a government web page that names you. Leave out the finance figure, the majority owner and the registration details.

**Are you a private university?** Add your accreditation ID. The registration number is the only item you may skip.

**Are you a public university?** Provide both an accreditation ID and a government web page naming you. You may omit the finance figure, the majority owner and the registration number.

**Are you a separate legal entity, or a lab, enterprise or fund that a government owns or controls?** Your registration details are still required.

**Did the portal ask your government agency for a business check?** Don't begin it yet. Speak to your account team or Anthropic support first.

None of these types lists the security contact as skippable. Name someone who can be reached 24/7, and if you apply on Claude Platform, make sure the contact is on your own email domain.